**Q: After a few weeks of experiments my workspace is littered with Claude Managed Agents sessions, environments and agents. What do I call in Python to put them away?**

Each of those three resource types has an `archive` method under `client.beta` in the Anthropic Python SDK, and each takes the resource's ID:

```python
client.beta.sessions.archive(session.id)
client.beta.environments.archive(env.id)
client.beta.agents.archive(agent.id)
```

Archiving tears down any live container and stops the resource from counting against your workspace quotas, while the record stays available for audit and retrieval. Some resources also offer `delete`, which removes the record entirely. For most workflows archive is the right choice, and delete is for cases where the record needs to be gone, such as test cleanup.